**Claude Fable 5.2 and Mythos 5.2: three readers**

Blocks of thinking written by Claude Fable 5.2 or Claude Mythos 5.2 can be read by Claude Fable 5.2, Claude Mythos 5.2, and Claude Opus 5.6. Under preserved thinking, which determines whether a model can use blocks sent back from earlier turns, these models can't read them: Claude Fable 5.1, Mythos 5.1, Opus 5.5, Sonnet 5.6, Sonnet 5.5, and Haiku 5.5. An unreadable block is dropped for that request without an error.